**Q: Building a model picker UI. Do I really have to type in each Claude model's limits by hand?**

No, Claude Platform has an API for this. The Models API lets you query a Claude model's limits and capabilities programmatically, so your picker can ask for them in code.

Claude Opus 5.5 is covered; its Claude API model ID is `claude-opus-5-5`. For reference while you build, its published specifications are a 1M-token context window, a 128K maximum output on the synchronous Messages API, text and image input, and text output.

One limit depends on how you call the model. On the Message Batches API, Claude Opus 5.5 supports up to 300k output tokens with the `output-300k-2026-03-24` beta header.